A Python developer for a bicycle-parts shop has finished experimenting in the terminal and now needs to call the assistant from her own web service, showing its text and cards on a staff page.

With `merchant_agent_sdk`, the Claude Agent SDK version of the merchant agent in Anthropic's anthropics/commerce-agents repository, she builds options and a toolset, opens a client and awaits a turn:

```python
from claude_agent_sdk import ClaudeSDKClient
from merchant_agent_sdk import make_options, run_turn

options, toolset = make_options(backend=MyMerchantBackend())
async with ClaudeSDKClient(options=options) as client:
    result = await run_turn(client, "Mark down the slow movers", toolset=toolset)
```

Leaving out `backend` uses the mock store. The result holds three things: `result.text` is the reply, `result.ui` is a list of `{"component": ..., "payload": ...}` items for her page to render, and `result.tool_calls` lists tool names in call order.